MCP Tunnels, the private beta feature that connects Claude to MCP servers in a private network, offers two deployment methods. Helm on Kubernetes is recommended for most customers: it automates tunnel provisioning and certificate renewal, and it stores credentials as Secrets. Docker Compose is meant for single-host or VM deployments. Both are reference deployments, and the customer is responsible for adapting them to meet its organization's security requirements.